**Question:** Two attempts to revoke a leaked token on our Claude Enterprise MCP tunnel both failed. Keep retrying, or escalate?

**Answer:** Escalate: two failed revokes of a leaked token call for the full compromise response, which shuts the tunnel down and replaces it. Other triggers include:

- A suspected intruder in a cluster or host running the tunnel stack. Respond for each tunnel with an install there.
- A suspected intruder in an Owner's account or session.
- A certificate authority (CA) or token on the tunnel that nobody can account for after each install's CA fingerprint was checked.

Possible exposure of the CA or server certificate private key, or of both a connect token and a setup token, also qualifies. When none of the compromise cases applies, use the procedure for responding to a leaked token.